# Worked example: an always-on Managed Agents worker in Python

A team has created a self-hosted environment for Claude Managed Agents, meaning the agent's tools run on the team's own machines. It now needs a worker, a long-running process that picks up work and executes tools. The team generates an environment key (`sk-ant-oat01-...`) on the environment's Console page, exports it as `ANTHROPIC_ENVIRONMENT_KEY`, and exports the `env_...` ID as `ANTHROPIC_ENVIRONMENT_ID`.

```python
import asyncio
import contextlib
import os
import signal
from anthropic import AsyncAnthropic
from anthropic.lib.environments import EnvironmentWorker


async def main() -> None:
    environment_key = os.environ["ANTHROPIC_ENVIRONMENT_KEY"]
    environment_id = os.environ["ANTHROPIC_ENVIRONMENT_ID"]
    async with AsyncAnthropic(auth_token=environment_key) as client:
        worker = EnvironmentWorker(
            client,
            environment_id=environment_id,
            environment_key=environment_key,
            workdir="/workspace",
        )
        task = asyncio.create_task(worker.run())
        loop = asyncio.get_running_loop()
        for signum in (signal.SIGINT, signal.SIGTERM):
            loop.add_signal_handler(signum, task.cancel)
        with contextlib.suppress(asyncio.CancelledError):
            await task


asyncio.run(main())
```

The key appears twice: as `auth_token` on the `AsyncAnthropic` client and as `environment_key` on the worker. `EnvironmentWorker` comes from `anthropic.lib.environments` and wraps the poll, dispatch and tool-execute cycle, so the program contains no polling logic of its own.

Because `worker.run()` loops until cancelled, the program starts it as a task and keeps a handle to it. SIGINT and SIGTERM both call `task.cancel`. On cancellation the worker stops the work item it has in flight and uploads changed memory files before it exits. The `contextlib.suppress` block lets `await task` finish without raising `asyncio.CancelledError` out of `main`.